`last_id` and `first_id` are fields in the response of the Claude API's List Invites endpoint (`GET /v1/organizations/invites`). `last_id` is the last ID in the `data` list of invites, and passing it as the `after_id` query parameter fetches the next page. `first_id` is the first ID in `data`, and passing it as `before_id` fetches the previous page. Each field is a string or null.